Everything works in a wine-pairing bot until the first request after a conversation summary, which the API refuses. The Python code converts response blocks to dictionaries by hand, and a printout shows two keys that the API never sent: `citations: null` and `text: null`.

The bot uses on-demand compaction (Claude API beta, `compact-2026-09-04` header), whose signed `compaction` block must be returned as received. A bare `model_dump()` inserts those two null fields, and the API rejects the altered block. The simplest route in the Python SDK is `client.beta.messages`, passing the content straight back:

```python
history = [{"role": "assistant", "content": summary.content}]
```

Code that stays on `client.messages` and serializes blocks itself has two safe methods:

```python
blocks = [block.to_dict() for block in summary.content]
# or
blocks = [block.model_dump(exclude_none=True) for block in summary.content]
```

Either one leaves the extra null fields out.